**`POST https://auth.claude.com/v1/oauth/token` after a timeout**

This endpoint performs the Linked billing (Claude Platform OAuth, beta) code exchange, turning an authorization code into a connection ID and OAuth tokens. A code works once and expires after 5 minutes, yet resending it after a timeout is safe. Should the first attempt never have arrived, a retry inside those 5 minutes succeeds. Should it have been processed, the retry returns `invalid_grant` and changes nothing.